An online bookstore's restocking agent, built on the Claude API, repeats the same small routine for each title: look up stock, look up recent sales, look up the supplier's price. Every lookup leaves its output in the conversation, although the buyer only cares about which titles to reorder.

Programmatic tool calling fits this pattern. On Claude Platform, it lets Claude write one script that makes a sequence of tool calls, and Anthropic's code execution sandbox runs that script. The intermediate tool results never enter the conversation history, so the stock counts, sales figures and prices don't pile up there as `tool_result` blocks, the blocks that normally carry tool outputs.

The signal to consider it is a repetitive chain of small tool calls that could run as a single script or batch, which is exactly what the restocking routine is.